**`messages[i] (system) changed` / `removed`**

These lines from `prefix_diff.py`, the script that compares a pair of Claude API requests, flag mid-conversation `role: "system"` messages that were not replayed faithfully. Re-rendering one in place or dropping several, as when a sub-agent transcript is replayed without them, breaks preserved thinking, which needs an unchanged history before each replayed `thinking` block. The patterns are `system_block_rerendered` and `system_blocks_stripped`. Persist these messages with the transcript and resend them verbatim.